**Explaining a change to the Anthropic SDK for Python**

Showing the problem with a before-and-after example is the first thing CLAUDE.md asks of an author who submits a change to anthropics/anthropic-sdk-python. The author then covers the change that was made and "how you know it works." If commits added later alter the scope, the author revises the text to match. All of this goes in the pull request description.